Renaming a session, editing its metadata, swapping its tools or MCP servers, and adjusting an existing cost cap all go through a single endpoint in Claude Managed Agents (beta). The fields are `title`, `metadata`, `agent.tools`, `agent.mcp_servers` and `budget`. Tool and MCP server changes need an `idle` session, and a budget cannot be introduced where none was set at creation. Changing the session's vaults is not possible here: `vault_ids` is rejected, being settable at create time only. The endpoint is `POST /v1/sessions/{session_id}`, named UpdateSession.